The merger-model skill in Anthropic's anthropics/financial-services repository gives Claude two instructions about how earnings per share (EPS) are presented. It says to always show both GAAP EPS and adjusted (cash) EPS where relevant. It also says to include purchase price allocation, and the reason it gives is that goodwill and intangible amortization matter for GAAP EPS.